**Q: We usually run three Claude apps gateway replicas, so I sized the Postgres connections for three. A colleague says that's too low. Why?**

Your colleague is right: size for the most replicas that run at the same time, not the usual number. Each Claude apps gateway replica opens up to `store.max_connections` connections, five by default, so the peak replica count decides the total.

Start from your autoscaling maximum, or from your replica count if you don't autoscale. Then add the extra replicas that a rolling update starts before it stops the old ones. On Amazon ECS with default settings, and on Cloud Run, the extras can be as many again, so three replicas can become six during an update. Multiply the peak by `store.max_connections` and keep the result at or below the connections left for the gateway.